A logistics firm's hand-written HTTP poller stops as soon as a response contains fewer items than it asked for. Later the team finds flagged cases from Anthropic that the poller never saved.

The stopping rule is the bug. In the Safety Cases API, a beta part of the Compliance API on Claude Platform, a list response holds `data` and `next_page`. A page can be short, or completely empty, while `next_page` is still set, so the number of items says nothing about whether more remain.

The poller should send the `next_page` value as the `page` parameter on the following request and repeat until `next_page` comes back as `null`. This applies both to lists of Safety Cases (Anthropic's cases about flagged messages) and to lists of Safety Notices (messages from Anthropic), and every page of each must be read.